Elena manages releases for a streaming service. Developers want the agent to deploy to dev without ceremony, while she insists on signing off on anything customers will see.

In Claude Code, a single `PreToolUse` hook on the MCP `release` tools makes this decision per environment and produces three tiers of autonomy:

| Environment | Allowlisted tools | What happens to `release` | Approver |
|---|---|---|---|
| Dev | `release`, `status`, `rollback` | Allowed by the hook | Nobody |
| Staging | `release`, `status`, `rollback` | The hook asks, or allows it from the pipeline on main | The engineer, or the approved merge |
| Production | `status`, `rollback` | Denied unless the hook allows it | The release manager, via the change ticket |

This setup uses one MCP server per environment, so environments can be told apart. Elena's developers deploy freely to dev, and in production the agent prepares the release while she authorizes it through the change ticket.